**Showing text that was cut off at the end of a turn**

An empty `content` array on the final response of a long turn doesn't prove that Claude produced nothing. Only complete blocks appear there, so a block interrupted partway is missing. An application using Resumable Messages (beta, Claude API) can still display the unfinished output, provided that the response didn't stop with `refusal`. There are two places to get it: the stream events of that block, or the response field named `incomplete_content`.